A technical writer has rewritten a confusing paragraph of documentation for the Anthropic SDK for Rust and is unsure whether prose edits are treated like code. The project's Individual Contributor License Agreement v2.2 defines a "Contribution" as any original work of authorship, including any modifications or additions to an existing work. The work has to be intentionally submitted to Anthropic, PBC for inclusion in, or documentation of, any of the products that Anthropic, PBC owns or manages; the agreement calls those products the "Work". His rewrite modifies an existing work and is meant as documentation of a product, so it fits the definition once he intentionally submits it. The definition also reaches past this one SDK, since the Work means any product owned or managed by the company.